An engineering lead sends counsel four small requests before sprint planning and needs to know which ones can go ahead. Counsel runs each through the `is-this-a-problem` skill from the product-legal plugin in Anthropic's anthropics/claude-for-legal repository.

The skill has Claude compare each question with the company's risk calibration table, built from past launch reviews, and respond by match:

- "Usually FYI": say so in one line, as in "You're fine — [pattern]. Ship it."
- "Usually requires work": name the work, such as a PIA (a review the skill's examples tie to new data collection), a vendor review or a claims check, give the timeline from the table, and offer to start it.
- "Usually blocks": stop the asker, because it needs a real look before anyone commits to a date.
- No match: say that nothing matches and call for a human look.

Counsel reviews each answer as a draft.